Priya is planning how her consultancy will hand out internal tools on a Claude Team plan. One plugin bundles large reference files, and she expects the catalog to keep growing. Before she builds anything, she wants to know where the ceilings are.

Organization plugin marketplaces in Claude, which owners manage in Organization settings > Plugins & skills, have three numeric limits that matter here. An uploaded plugin ZIP can be 200 MB at most, and that cap is enforced on both the client side and the server side. A single marketplace holds up to 1000 plugins, whether it is filled by manual uploads or synced from GitHub or GitLab. Each sync operation has a 30-minute timeout.

Priya trims the reference files until the ZIP fits within 200 MB. If a marketplace reaches capacity later, she can remove unused plugins.